Priya leads a small team that is designing an MCP server for a theatre's box office. Their whiteboard lists ticket refunds, seating charts and a nightly sales-summary request, and nobody can agree on how to sort them.

The MCP specification gives a sorting rule: tools, resources and prompts differ by who decides to use them. In Claude Code, Claude calls tools, a person attaches resources (data such as a document), and a person sends prompts (saved messages). Tools therefore cover what Claude does and looks up, while resources and prompts cover what a person gives Claude.

Applied to the whiteboard, a refund is a tool, a seating chart that a manager picks is a resource, and the nightly request is a prompt. One exception applies: Claude Code has built-in tools that let Claude find and read resources itself.